**Filling GenAI convention cache attributes from Claude Code data**

The OpenTelemetry GenAI semantic conventions keep prompt cache reads and cache writes in separate attributes. Writes go in `gen_ai.usage.cache_write.input_tokens`, or in `gen_ai.usage.cache_creation.input_tokens` under older versions of the conventions, and the right choice is the one the monitoring backend expects. Reads go in `gen_ai.usage.cache_read.input_tokens`. On the Claude Code side, the value for writes comes from `cache_creation_tokens` and the value for reads comes from `cache_read_tokens`.